**What's the difference between `tool_reference` and `tool_definition` when adding tools mid-conversation, and can I mix them?**

Both go inside a `tool_addition` block in a Claude API system message. A `tool_reference` offers, by name, a tool you already declared. A `tool_definition` supplies a new tool in full, and it needs the beta header `inline-tools-2026-09-15`. A single system message can carry both:

```json
{
  "role": "system",
  "content": [
    {
      "type": "tool_addition",
      "tool": { "type": "tool_reference", "name": "search_tickets" }
    },
    {
      "type": "tool_addition",
      "tool": {
        "type": "tool_definition",
        "definition": {
          "name": "get_weather",
          "description": "Get the current weather in a city.",
          "input_schema": {
            "type": "object",
            "properties": { "city": { "type": "string" } },
            "required": ["city"]
          }
        }
      }
    }
  ]
}
```

Here `search_tickets` was declared earlier, while `get_weather` is defined on the spot.